An engineering manager at a logistics company is reviewing a plan for a service that looks up MCP tunnels through the Claude API. He assumes that any breaking change would come with a period of advance warning, and he wants to confirm that before approving the schedule.

That assumption does not hold here. The Claude API's Tunnels API, which includes the Get Tunnel endpoint `GET /v1/tunnels/{tunnel_id}`, is in research preview, and it may change without a deprecation period. His team cannot count on old behavior being kept alive while they adapt. Every request also has to carry the `anthropic-beta: mcp-tunnels-2026-06-22` header.

He approves the plan with one change: all calls to the Tunnels API go into a single small module, so that a change in the research preview means editing one place in the team's code.